**An idle event with `retries_exhausted` means every script has finished, right? Our handler has always assumed so.**

That assumption has an exception. In Claude Managed Agents (beta) with async tools, an idle event normally carries a stop's own reason when none of the agent's scripts is open. An `exhausted` error from outside a model request (a `session.error` whose `retry_status` has the type `exhausted`) can break that pattern when it comes as a thread starts to run again.

Two situations produce it: you have just answered the last call that waited on you, or the server has just resumed its work on a `running` thread. In both, the idle event has `retries_exhausted` even though scripts are still open. The server ends those scripts when the thread next runs.